**Sorting Claude API failures into coarse groups in C#**

Some C# applications only need to know whether a Claude API call failed on the client side, on the server side or on the network. The Anthropic C# SDK, whose exception names all carry the `Anthropic` prefix, has a class for each group. Any 4xx response can be caught through the shared parent `Anthropic4xxException`, statuses of 500 and above through `Anthropic5xxException`, and network problems through `AnthropicIOException`. The base class for a closing clause is `AnthropicApiException`. Because 429 is a 4xx status that is retryable (unless a spend cap caused it), its specific clause belongs earlier.

```csharp
catch (AnthropicRateLimitException e) { /* 429 */ }
catch (Anthropic4xxException e) { /* other 4xx */ }
catch (Anthropic5xxException e) { /* >=500 */ }
```